**A leftover credential that can still change a tunnel's CAs**

Someone may have created a token for a Claude Enterprise MCP tunnel whose holder can add or revoke a certificate authority (CA) until the token is revoked or expires. When you supply your own certificates for a Docker Compose install, find out first whether the tunnel has one. If it does, get it revoked, print each install's CA fingerprint, and have an Owner compare those fingerprints with **Certificates** on the tunnel's page. Certificate setup follows after that. The credential in question is the setup token.